**Engineering memo: why our Go and PHP services see different Files API responses**

Our two services call the Claude Files API against the same workspace, and neither passes any beta names. The Go service reports an `expires_at` on every file, while the PHP service never does.

**Cause.** The Go service calls the stable namespace, `client.Files`. The PHP service calls `$client->beta->files` on an SDK release older than 0.45.0. Older releases attach `anthropic-beta: files-api-2025-04-14` to every call in the beta namespace, even when the code lists no betas, and that header selects the beta response shapes. The beta namespace sheds the header only on releases that stopped sending it.

**What PHP is missing.** `expires_at` is an RFC 3339 timestamp giving the moment a file expires. Without the header it is on every file object, and `null` means that no expiration was set. With the header it is never returned.

**Change.** Move PHP to `$client->files`. For other teams, the stable names are:

| SDK | Stable namespace |
| --- | --- |
| Python, TypeScript, Ruby | `client.files` |
| C#, Go | `client.Files` |
| Java, Rust | `client.files()` |
| PHP | `$client->files` |

**Ship together with it.** The PHP listing loop reads `has_more` and `last_id` and sends `after_id`. Once the header is gone, the list response is `{ data, next_page }` in place of `{ data, has_more, first_id, last_id }`, and `before_id` and `after_id` are rejected with a 400 error. The loop must send `next_page` back as the `page` query parameter or use the SDK's auto-pagination helpers. Where the service only checks files that it already knows, it can request up to 100 `ids[]` in one call.